Client-side fallback lives in the Anthropic SDKs, where it takes the form of a middleware. Its input is a list of fallback models that you provide. When a Claude request is refused, which the safety classifiers on some models can cause, the middleware retries that request on the fallback models in your list.